Standard Unicode characters mark the scope of Claude's language support: it processes input and generates output in most world languages that use them. Performance is not uniform. Widely spoken languages are particularly strong, and languages with fewer digital resources still get meaningful capabilities. Anthropic's benchmark table covers only some of the languages Claude is capable in, so developers should run their own tests on every language relevant to their use case.